**`_iterSSEMessages` and the SDK's testing rules**

`_iterSSEMessages` is the example of an SDK internal that the CLAUDE.md of anthropic-sdk-typescript tells test authors to reuse, instead of writing a second parser for SSE (server-sent events). The testing rules also assign `test.each` to cases that differ only in input and snapshots to large expected values. A new header merge rule needs a case in `tests/buildHeaders.test.ts` for each `HeadersLike` shape.